**Q: I moved my MCP server to Streamable HTTP with `createMcpHandler` (TypeScript SDK v2). I assume calling `disable()` on a tool's handle is still how I announce that the tool list changed?**

That's not the route to use there. Behind `createMcpHandler`, every request is served by its own server instance, so you publish changes through the handler object and not through the handles that registration returns:

```typescript
const handler = createMcpHandler(createServer);
handler.notify.toolsChanged();
handler.notify.resourcesChanged();
```

The first call covers tools and the second covers resources. The Node/TypeScript SDK v2 guide in Anthropic's mcp-builder skill also advises restraint: send a notification only when the server's capabilities have actually changed.